**Why a PDF is converted before it is sent to Claude**

A PDF sitting on disk goes through a conversion step before Anthropic's Claude Cookbook PDF notebook (August 15, 2023) sends it to the Claude API. The file's bytes are read and re-encoded, because the notebook describes the PDF document block, which delivers the PDF inside a message, as requiring one particular format. That format is base64-encoded bytes. In Python, with `binary_data` holding the bytes read from the file, the conversion is:

```python
import base64
base64_string = base64.standard_b64encode(binary_data).decode("utf-8")
```